**Q: My SessionStart hook has a branch for `"resume"`, and I expected forked sessions to land there too. On a recent Claude Agent SDK for TypeScript they don't. Why?**

Forks got their own value. Before version 0.3.214 of the TypeScript SDK, a session that began as a fork was reported to SessionStart hooks with source `"resume"`. That release changed the hooks to report source `"fork"` for such sessions. If your resume logic should also run for forked sessions, handle both `"resume"` and `"fork"`. If you want forks treated differently, the separate value lets the hook distinguish them on 0.3.214 and later.